Amazon Bedrock is one of three destinations to which a self-hosted Claude Managed Agents server never sends `metadata.user_id`, the request-body field that elsewhere carries the `cma-server` label. The second is Claude Models on Google Cloud (Google managed). The third is a model gateway that takes a request format other than the Claude API's. Model calls to any of these go out without the field.